**How to start with Claude Tag before connecting any tools**

Claude Tag needs no tool connections to be useful. As soon as Claude is in your workspace, it can use what a channel already holds: the messages, the files and the discussion. These steps show what Claude already understands about your work.

1. **Tag Claude in a thread and state what you want.** Try "@Claude what matters in this thread?" Claude reads what it needs, does the task, posts the result in that thread and tags you back.

2. **Ask it to find one specific thing.** A request such as "@Claude where did we settle the launch date?" gets the answer along with where it came from.

3. **Turn a discussion into real work.** After the team talks through an idea, ask Claude to make something concrete to work from. Take the result from there yourself, keep refining it with Claude by replying with a change, or hand the thread to a teammate.

4. **Correct it when the result is not how your team works.** If a summary runs too long, say so. Claude remembers for next time, and its fit with the channel improves the longer you work together.

5. **Hand off something ongoing.** Ask for a task on a schedule, for example "@Claude post a recap of this channel every Monday morning." Any team member can make that request. You set it up once, and Claude runs it on its own until you stop it.